Before each deploy, a language-flashcard app's pipeline should confirm that the model name in its config file is spelled correctly. The current check sends a throwaway "hello" prompt, which forces the pipeline to hold a role that can send messages.

Claude Models on Google Cloud (Anthropic managed) has two read-only routes for models, each with its own Google Cloud IAM permission:

- `models.get` authorizes `GET /v1/models/{model_id}`.
- `models.list` authorizes `GET /v1/models`.

All three predefined roles hold both permissions: `roles/claude.admin`, `roles/claude.user` and `roles/claude.viewer`. The pipeline can look up the configured ID with `GET /v1/models/{model_id}` or fetch the list with `GET /v1/models`, and the narrowest role is enough for either. The developer drops the test prompt and grants the pipeline `roles/claude.viewer` on the Google Cloud project. That role can't send messages or count tokens, and this check needs neither.